**Course design note: where Lesson 7 fits in "AI Fluency for Creative Work"**

The Claude Academy course "AI Fluency for Creative Work" builds toward one culminating artifact, a personal AI use policy. The final lesson assembles that policy from four things the learner has already made:

- the articulation
- the lens analyses
- the decision memo
- the role map

Lesson 7, "AI roles as Delegation outcomes", comes directly before that final lesson, and it is where learners map their own AI touchpoints, the places AI shows up in their practice, to roles. The lesson is 30 minutes long. Within that time, a 7-minute video introduces the five shapes a Delegation decision tends to take, a Delegation decision being a choice about the part AI plays in the work.

Those shapes are the five roles: No AI, Consultant, Tool Builder, Co-Creator and Medium. The course frames them as a vocabulary for decisions, which gives a learner a name to attach to each touchpoint on the map. Each of the five also has its own Diligence profile, Diligence being a second term of the course alongside Delegation.

A learner who wants to write a personal policy on AI use in creative work therefore meets the five roles in Lesson 7 and carries the resulting map into the final lesson, where it joins the other three pieces.